**Nobody on the team can sign in to Claude Code with their Console account since this morning. The only change was an admin archiving an unused-looking workspace. Related?**

Check whether the archived workspace was the one named Claude Code. Anthropic creates that workspace automatically the first time a member of your Claude Platform organization signs in to Claude Code with a Claude Console account, so it can look like something nobody set up on purpose. Archiving it disables Claude Code sign-in through Console billing, and the effect covers the whole organization. Every member is affected, including people who had nothing to do with the archive action, which matches the team-wide failure you describe.